To describe one field on a PDF form that lacks fillable fields, the research-agent PDF skill in the anthropics/claude-agent-sdk-demos repository records six things. The page goes in `page_number`, an explanation of the field in `description`, and the label's wording in `field_label`. The rectangle around the label is `label_bounding_box`, the rectangle where data belongs is `entry_bounding_box`, and the text to add is held in `entry_text`. According to the skill's FORMS.md, these six keys together make up one entry of the `form_fields` list in `fields.json`.